# Worked example: planning a refactor in an unfamiliar terminal with Claude Code

Priya opens Claude Code in a terminal she has not used before and wants to review an approach before any file changes.

She starts by pressing **`?`**. Claude Code's keyboard shortcuts vary slightly by terminal and IDE, and this key, pressed inside a session, shows the exact list for the current environment.

Next she changes the permission mode, which controls what Claude may do without asking. New terminal sessions start in auto mode by default. **Shift + Tab** steps through `auto → manual → acceptEdits → plan`, so three presses bring her to `plan`. Her setup does not have `bypassPermissions` enabled; if it did, that mode would also be part of the rotation. Plan mode is read-only, which means Claude proposes an approach but will not edit files or run commands.

She sends her request:

```text
Propose a way to split the payment module into smaller pieces
```

A few lines into the answer, she sees that Claude is describing a rewrite of the public interface, which she wants left alone. One press of **Esc** interrupts the response and returns control of the prompt to her.

To avoid recalling her wording from memory, she uses the **↑ / ↓** keys, which scroll through prompt history, and finds the original request. Her follow-up adds the missing constraint: keep the public interface unchanged.

Once the plan looks right, Priya presses **Shift + Tab** until the mode is `acceptEdits`. File edits are then auto-approved for the rest of the session, and shell commands still ask for approval.